Adaptive thinking is always on for Claude Fable 5.2 in the Messages API. A request can leave out the `thinking` parameter or send it in this form:

```json
{"thinking": {"type": "adaptive"}}
```

Two other forms return a 400 error. One is `thinking: {"type": "enabled"}` with `budget_tokens`, and the other is `thinking: {"type": "disabled"}`. Since neither a token budget nor an off switch is accepted, the effort parameter is the control for how deeply Claude Fable 5.2 thinks.